**Keeping up with Zoom SDK version changes**

Teams that maintain a Zoom Contact Center integration need a routine for SDK versions, since Zoom enforces minimums each quarter, according to the partner-built Zoom plugin in the anthropics/knowledge-work-plugins repository. The recommended routine has three habits: recording which SDK version is running through runtime telemetry, upgrading on a fixed schedule, and checking critical flows whenever a release goes out. The plugin's Contact Center skill lists these habits as its "Practical Policy" in the file `versioning-and-compatibility.md`.